Cowork is one of the products governed by Inference hooks, the Claude Enterprise feature that lets an organization's AI security server deny a request before inference. After a denial, a Cowork user edits the denied message if it is their latest one. That edit resends attached files. **Restart from here** resends the whole message unchanged, so it doesn't remove the denied content. When the content sits in a file or in an earlier message, the user selects **New task**.